**I saw a Security Guidance warning once and then it didn't come back in the same session. That's intended, right?**

Yes, that is how the plugin is designed. Warnings from the Security Guidance plugin in the Claude marketplace are session-scoped, so you see each warning only once per session. Suppose Claude attempts an edit that uses `innerHTML` and the plugin shows its alert about XSS (cross-site scripting) risk. That same warning will not be shown again during the session. The limit applies to each warning separately, so a different one, such as the warning about GitHub Actions injection when a workflow file is edited, can still appear.